# `resolveSettings()` in the TypeScript Agent SDK

`resolveSettings()` works out the effective Claude Code settings for a given directory. It uses the same merge engine as the CLI yet does not spawn the Claude CLI, which makes it a way to inspect the configuration a `query()` call would see before you invoke one. The function is alpha, so its API may change before stabilization, and the snapshot it returns can differ from what a live `query()` session applies.

```typescript
function resolveSettings(
  options?: ResolveSettingsOptions
): Promise<ResolvedSettings>;
```